**Q: I'm new to the Claude for Manufacturing plugin. When the morning report runs, how does it know where my machines sit on the floor? And what happens if we never set that up?**

The `daily-production-report` skill (in anthropics/claude-plugins-official) looks for a saved layout on every run. First `plant_setup.py find` brings in the plant setup page. The skill then reads the `### Floor layout - <site>` section of the plant profile, the file at `profile_path`. A layout with no `Layout version` line is read as version 1, using the defaults in the floor-layout contract.

If no layout is found, the report does not fail. The floor schematic is skipped with a one-line statement and the rest of the report carries on. An unattended run never writes.